**Shaping output in the `ant` CLI: transforms, raw values and formats**

The `ant` CLI is the command-line tool for the Claude API, and a small family of flags controls what it prints. `--transform` selects a part of the response, `--raw-output` drops the quotes from the selected value, and `--format` chooses the output format.

On a list endpoint, the pair `--transform id --raw-output` yields a bare ID on every line. That shape suits ordinary shell tools, so `head` and `xargs` can consume it directly. A transform can also reach into nested data. When listing the events of a Claude Managed Agents session, `content.0.text` selects the text of the first block in each message:

```bash
ant beta:sessions:events list \
  --session-id session_01JZCh78XvmxJjiXVy3oSi7K \
  --type user.message \
  --type agent.message \
  --transform 'content.0.text' \
  --raw-output \
  --format auto
```

Run this once the agent has replied. The two `--type` flags each name an event type to include. The last flag matters in a terminal, where list commands open an interactive explorer by default and `--format auto` overrides it.

Error responses have their own pair of flags. `--transform-error` and `--format-error` behave like `--transform` and `--format`, but they act on what the API returns when a request fails. Asking for an agent ID that does not exist shows the effect:

```bash
ant beta:agents retrieve --agent-id agent_011CZZVDfwpymJkThABEftc3 \
  --transform-error error.message --raw-output
```

```text
GET "https://api.anthropic.com/v1/agents/agent_011CZZVDfwpymJkThABEftc3": 404 Not Found
Agent not found.
```

The first line reports the request and its status, and the second is the unquoted `error.message` field. An error transform that matches nothing leaves the output uncut: the CLI prints the response body in full.